**Source labels for third-party text in tool results**

A source label says where third-party text came from. In a Claude Messages API application that uses async tools, where results can arrive long after their calls, the application's code should add this information to the tool result that passes the text on. For example, it can say that the text is the body of an email from an outside sender. The label lowers prompt injection risk without removing it. A Python sketch:

```python
def label_email(body):
    return "Body of an email from an outside sender:\n" + body
```